**Read `ip link` first, then write the rules that drop sandbox pings**

What `ip link` prints on a sandbox node decides how to write the ping-blocking rules for self-hosted Claude Managed Agents on Kubernetes. If the pods' interfaces have no `master`, their prefix takes the place of `veth` in `-i veth+`. If they do have one, its name replaces `veth+` entirely, plus sign included. On a k3s node where the `master` is `cni0`, the rules become:

```bash
iptables -w -t mangle -I PREROUTING 1 -i cni0 -p icmp --icmp-type echo-request -j DROP
ip6tables -w -t mangle -I PREROUTING 1 -i cni0 -p ipv6-icmp --icmpv6-type echo-request -j DROP
```